"Render or participant state mismatch" is one of four issues in the Zoom Video SDK macOS troubleshooting guide that ships with the Zoom plugin in Anthropic's `knowledge-work-plugins` repository. The guide gives two remedies. UI updates should be reconciled with the order in which delegate events arrive, and the app should explicitly handle reconnect transitions and window lifecycle transitions.